An adjuster who needs a settlement figure on a first-party physical damage claim, with the customer still on the phone, triggers one specific procedure in the desk_agent eval from Anthropic's claude-cookbooks latency cookbook. The assistant must take the steps in their listed order and rely on nothing outside the claim file. If the tables and definitions in Sections 1 to 6 could be read more than one way, this procedure settles the reading. It is Section 9, "Desk Settlement Procedure (Live Calls)", of the policy manual written for the invented insurer Acme Insurance.